Lena manages a small consulting team and is updating the report template. She wants a standard block at the end where consultants explain their use of Claude and other tools, but so far the block holds only a heading and a blank box.

The block she is designing is an AI diligence statement, which discloses AI's role in the work and commits the author to responsibility for it. It should include five elements, and each one can become a prompt in her template:

1. What AI assisted with, named as specific tasks.
2. Which AI tool was used.
3. What the author reviewed, and their general involvement in driving the process.
4. What the author changed.
5. Who is responsible for the final output.

A consultant filling in all five lines gives the client an account of both the AI's contribution and the human work around it.